Escalation policies, levels and paths in the Rootly incident management platform each have a matching tool name that an AI agent can use: `create_escalation_policy`, `create_escalation_level`, `create_escalation_level_paths` and `create_escalation_path`. Responder availability and incidents show up in two further names, `check_responder_availability` and `collect_incidents`. These six tools are among those that the Claude marketplace lists for the Rootly MCP server, also called the Rootly connector.